**I need Claude Code's debug logs in one particular file so I can attach it to a ticket. Do I pass `--debug` plus some env var? I already have `CLAUDE_CODE_DEBUG_LOGS_DIR` set in my shell.**

One flag covers it. `--debug-file <path>` writes debug logs to the specific file path you give it:

```bash
claude --debug-file /tmp/claude-debug.log
```

Adding `--debug` just to switch debugging on is unnecessary, because `--debug-file` implicitly enables debug mode. You can also leave your environment variable as it is. The flag takes precedence over `CLAUDE_CODE_DEBUG_LOGS_DIR`, so with the command above the logs go to `/tmp/claude-debug.log` even though the variable is set.